**Q: I read that Claude can't say "I" anywhere in a portfolio-rebalance-review run, chat included. Is that so?**

A: The rule is narrower than that. The portfolio-rebalance-review skill in Anthropic's Claude for Financial Advisors plugin requires the review file to be written in the advisor's voice or in none. Claude never appears in that file as "I", "me" or "my", either in the drift analysis or in the rebalance rationale memo. The memo is a books-and-records item that other people read without the conversation around it. The closing chat reply is a message rather than part of the file, so the first-person rule doesn't cover it.